**Where does a Claude Code subagent's memory live on disk, and which setting lets my teammates share it?**

The location depends on the scope you give the `memory` frontmatter field, which has three options:

- `user` stores it in a folder named after the subagent inside `~/.claude/agent-memory/`. Choose it for learnings that should carry across all your projects.
- `project` stores it in `.claude/agent-memory/<name-of-agent>/`. Choose it for project-specific knowledge that you want to share through version control.
- `local` stores it in `.claude/agent-memory-local/<name-of-agent>/`. Choose it for project-specific knowledge that shouldn't be checked in.

For sharing with teammates, set `memory: project`, which is also the recommended default scope. None of the scopes has any effect while auto memory is turned off.